**Worked example: matching a research job to Craft's tool names**

Suppose a user has spent a conversation with Claude gathering notes on garden design and wants to keep them. The Craft plugin's Claude Marketplace listing addresses this situation: it says Craft gives Claude a persistent workspace to save research, draft content, track to-dos and organize everything into folders, so that a user's thinking lives beyond the conversation. The listing gives its tools by name only, so the matches below rest on those names.

1. *Seeing what exists.* Two listing tools fit this step, `folders_list` for folders and `documents_list` for documents.
2. *Starting a document for the notes.* The name that matches is `documents_create`.
3. *Putting in content.* Craft offers `blocks_add` among its block tools, along with a separate `markdown_add` tool.
4. *Revising the draft.* `blocks_get`, `blocks_update`, `blocks_move` and `blocks_delete` carry the verbs for fetching, changing, relocating and removing blocks, and `blocks_revert` completes the set of six block tools.
5. *Filing or discarding.* `documents_move` and `documents_delete` are the two remaining document tools.

This walk-through touches twelve tool names in total: six for blocks, one for Markdown, four for documents and one for folders. The verb move appears at two levels, once in `blocks_move` and once in `documents_move`. Delete does the same, in `blocks_delete` and `documents_delete`. For folders, `folders_list` is the only tool that Craft's page names.